**How to unblock requests for a directory connector in a Claude Enterprise organization**

These steps use the Claude API's Delete Connector Request Block endpoint to lift a block so that members can ask for a connector again. The endpoint belongs to the Connectors API, which is in beta for Claude Enterprise organizations only; Claude Platform (Claude Console) organizations and organizations with HIPAA readiness enabled are excluded.

1. Obtain an Admin API key that has the `write:connector_requests` scope. That is the credential the endpoint accepts. Store it in `ANTHROPIC_API_KEY`.

2. Find the connector's directory listing ID, which begins with `mcpd_`. It appears as `directory_connector.id` on Connector Request Blocks and on Connector Requests. Store it in `DIRECTORY_CONNECTOR_ID`, which fills the `directory_connector_id` path parameter.

3. Send the request with the beta header `anthropic-beta: ce-connectors-2026-09-16`. The header is mandatory on every call, and omitting it produces a `404` that looks exactly as though the endpoint did not exist.

```bash
curl https://api.anthropic.com/v1/organizations/connector_request_blocks/$DIRECTORY_CONNECTOR_ID \
    -X DELETE \
    -H 'anthropic-version: 2026-10-21' \
    -H 'anthropic-beta: ce-connectors-2026-09-16' \
    -H "Authorization: Bearer $ANTHROPIC_API_KEY"
```

4. Read the response. Success is HTTP 200 with a `BetaDeletedConnectorRequestBlock` object of this shape:

```json
{
  "directory_connector_id": "directory_connector_id",
  "type": "connector_request_block_deleted"
}
```

The `type` field always holds `connector_request_block_deleted`. In a real response, `directory_connector_id` holds the `mcpd_` ID of the connector whose block was removed, which you can compare with the ID you sent.